A computer vision student is writing a Windows program that counts hand raises in a study group. He needs code that runs for every incoming picture, plus a signal for when the picture feed switches on or off.

The Zoom Video SDK for Windows supplies both through `IZoomVideoSDKRawDataPipeDelegate`, a callback interface with exactly two methods:

```cpp
class IZoomVideoSDKRawDataPipeDelegate {
public:
    virtual void onRawDataFrameReceived(YUVRawDataI420* data) = 0;
    virtual void onRawDataStatusChanged(RawDataStatus status) = 0;
};

enum RawDataStatus {
    RawData_On,
    RawData_Off
};
```

His detection code goes in `onRawDataFrameReceived`, which passes a `YUVRawDataI420*`, the SDK's raw video frame. His start and pause logic goes in `onRawDataStatusChanged`, whose argument is either `RawData_On` or `RawData_Off`. Both methods are pure virtual, so his class overrides each. The definition appears in the Windows API reference of the partner-built Zoom plugin.